**The List Credentials response: `data` and `next_page`**

The response of List Credentials, the beta Claude API endpoint `GET /v1/vaults/{vault_id}/credentials`, has two fields. `data` is an array of `BetaManagedAgentsCredential` objects, the vault credentials on the current page, ordered newest first. `next_page` is a string or null: it holds a pagination token for the next page, or null if no more results exist. The credential below is shortened to two fields.

```json
{
  "data": [
    {
      "id": "vcrd_011CZkZEMt8gZan2iYPQfSkw",
      "type": "vault_credential"
    }
  ],
  "next_page": "page_MjAyNS0wNS0xNFQwMDowMDowMFo="
}
```